Choosing between a DM, a public channel and a private channel in Slack affects who can take part in the work, which resources Claude can reach, and where the things Claude learns are kept. It does not give you a different Claude, since Claude is identical in all three settings. These are the distinctions that matter when deciding where to use Claude Tag, Claude's membership in a Slack workspace.